**What an email-agent listener can do to a message**

Once a TypeScript listener handler in the Claude Agent SDK email-agent demo has matched an email, it can archive it with `archiveEmail(emailId)`, toggle its star through `starEmail(emailId)` or `unstarEmail(emailId)`, and change read state with `markAsRead(emailId)` or `markAsUnread(emailId)`. Gmail labels go on with `addLabel(emailId, label)` and come off with `removeLabel(emailId, label)`. Alerting the user is `notify(message, options)`, and asking Claude for structured output is `callAgent<T>(options)`. The ID in the example handlers is `email.messageId`:

```typescript
await context.markAsRead(email.messageId);
```

All nine methods live on the handler's `context` argument, typed `ListenerContext`.